**An odd release date on a timeline**

Marguerite is drawing a timeline of Claude models for a team presentation. One entry lands at an implausibly early date, and many rows have an empty cell where she expected the date a model began to be phased out.

Both results follow from how the Claude Models API (`GET /v1/models`) defines its dates. `created_at` is an RFC 3339 datetime string for the model's release, and it may be set to an epoch value if the release date is unknown. `deprecated_at` is the RFC 3339 time of the model's most recent deprecation. It is populated for models whose `lifecycle` is `deprecated` or `retired`, and it is `null` while the model is `active`.

So Marguerite labels an epoch `created_at` as "release date unknown" rather than plotting it. She reads a null `deprecated_at` as an active model, not as missing data.